**Worked example: a six-month data scientist**

The worker-classification skill in Anthropic's employment-legal plugin, part of the claude-for-legal repository, offers this sample invocation:

```
/employment-legal:worker-classification
We want to bring on a data scientist for 6 months, working out of our
SF office, using our tools, embedded in our analytics team.
```

The skill's intake spans six areas: the work, control, economics, the arrangement, the purpose(s) of the classification, and jurisdiction, defined as where the person will physically perform the work. Claude is told to extract details given upfront and ask only about the gaps. Here the SF office speaks to jurisdiction, and three other areas show how much remains open.

*The work.* The request names a role but does not describe daily tasks. The intake asks whether the work is core or peripheral to the business (a software engineer at a software company counts as core, an IT contractor at a law firm as more peripheral), whether it is a defined project with a clear end or indefinite work, and how specialized the skill is.

*Economics.* "Using our tools" addresses who provides equipment, tools or software. Still unanswered are the pay basis (hourly, daily or fixed project fee), exclusivity, financial risk such as profit beyond the fee or a loss, and whether the person has a business entity like an LLC, S-corp or sole proprietorship.

*The arrangement.* Six months gives the rough length. The user has not said whether the structure is direct contractor, staffing agency temp or vendor/SOW (company-to-company), or whether a written contract is planned. Choosing a staffing agency raises two more questions: who pays the worker and who controls day-to-day work. The intake also asks whether the person will work alongside employees doing similar work.